After a Slack channel is set up successfully for Claude Tag, the caller receives its identifier (`id`), two timestamps (`created_at`, `updated_at`), its `settings`, Slack's own `channel_id` and `workspace_id` under `slack`, and the origin of each setting under `sources`. An origin entry of the form `{"type": "slack_channel", "slack_channel_id": ...}` points to the channel itself. These fields make up the object with `type: "slack_channel"` that the beta Set Up Slack Channel endpoint returns with HTTP status 200.